Out of 800 transcripts that a museum's IT team copies to a shared archive, one refuses to load, and the script aborts the whole batch. The 503 message mentions `retention overrides` and reads `for this session`.

The Compliance API local session retrieve and messages endpoints (local sessions run on users' machines) return this `overloaded_error` when a retention or data-handling setting for the session could not be evaluated yet. It can persist for an extended period, so the script should skip that session ID, finish the export and retry the session on a later run:

```python
if resp.status_code == 503 and "retention overrides" in resp.json()["error"]["message"]:
    retry_later.append(session_id)
    continue
```

This Python snippet saves the ID without a cursor on purpose. Messages page cursors expire 24 hours after the walk's first page, so the later attempt starts without `page`.